**Q: Okay, so besides the direct quotes, what else does Claude pull out of the earnings call when it runs the S&P Global earnings preview skill? I'm curious how much analysis lands in that notes file.**

In the S&P Global plugin's earnings-preview-single skill (anthropics/financial-services repository), the file `/tmp/earnings-preview/transcript-extracts.txt` has five sections after the verbatim quotes. Guidance is quantitative only, with each metric given as the range or point estimate that management stated. Key drivers are listed with supporting data points. Headwinds and risks are quantified if a figure is available. Analyst Q&A themes capture what analysts pushed on during the call. The last section is a synthesis of themes to watch next quarter.